A bookkeeper at a small software studio wants to close out a supplier's charge that was paid on-chain. Some days she has the payment's hash, some days only the bill number, and occasionally both.

The `tres-invoice-bill-matching` skill, part of the TRES Finance plugin for Claude Code, handles each case in its Step 3, where Claude fetches the object she already knows and produces ranked match suggestions. What she supplies decides the path. With a transaction hash, Claude follows Branch A and looks for invoices or bills in the connected ERP (Xero, QuickBooks Online or NetSuite). With an invoice or bill ID or number, Claude follows Branch B and looks for transactions in the TRES ledger. When she gives both a hash and an ID, the match is already determined, so the skill tells Claude to skip ahead to Step 5, which configures the payment account and optional fiat alignment.